**The `system` parameter of `converse` on Amazon Bedrock**

`system` is the top-level parameter of the Amazon Bedrock `converse` function that carries a system prompt, the text that tells Claude what role to adopt. It sits beside `modelId`, which identifies the model, and `messages`, which holds the conversation. In Python:

```python
system_prompt = """
You are an AWS cloud support specialist. Your job is to answer user queries related 
to cloud hosting services on AWS.
"""

response = client.converse(
    modelId=model_id, 
    messages=messages, 
    system=[{"text": system_prompt}]
)
```

The prompt string is wrapped in a dictionary inside a list.